**Q: I fixed a typo in our Claude for Office manifest and re-uploaded it without touching the version number. Admin Center just replaces the file, doesn't it?**

It doesn't. M365 Admin Center silently ignores a re-upload of an Office add-in manifest that has the same `<Version>`, so you get no warning that nothing happened. The `debug` command of Anthropic's claude-for-msft-365-install plugin is explicit that a fix uploaded without bumping the fourth segment of the version never took effect. To see what is really being served, open M365 Admin Center → Integrated apps, select your add-in, and check the listed version. Then bump the fourth segment and upload the manifest again.